**Q: Command to launch the renewal-briefing exercise in agent-sdk-workshop?**

That exercise is the Account Intelligence breakout in Anthropic's `anthropics/agent-sdk-workshop` repository, and you start it with:

```bash
./workshop breakout account-intelligence
```

The `breakout` subcommand is followed by the exercise's name, `account-intelligence`. It runs the Account Intelligence Agent, which prepares an account executive for a renewal call by reviewing an account's usage, interaction history and risk signals. A good first request is the default test prompt: "Brief me on Pelledryn Data Sciences (A-2201) before Friday's renewal call".